**The "Sign in again" prompt**

**Sign in again** is the prompt that Claude Desktop on 3P with Microsoft Foundry shows when it can no longer renew a user's Entra ID credential silently. Clicking it reopens the sign-in flow that is configured. With the device-code and browser flows, the prompt appears once the stored refresh token expires or is revoked. With the broker flow, it appears when the operating system's broker can no longer renew the token silently.